**Q: Tokens are cheaper on Claude Mythos 5.2 than on Claude Mythos 5. Can I just scale our cost dashboard by the price difference?**

Measure again instead. The rates did drop, from $10 USD input and $50 USD output per million tokens on Claude Mythos 5 to $8 and $40 on Claude Mythos 5.2, but the migration calls for fresh baselines for both cost and latency.

Re-run your effort sweep as well, meaning a comparison of the effort levels on your own workload; the effort parameter controls how deeply Claude Mythos 5.2 thinks. Finally, review the system prompts, skills and other instructions you're carrying over, because they were designed for an earlier model.